The `Background work is running` exit dialog in Claude Code began offering a `Move to background and exit` option in v2.1.198. That release also extended the exit handoff to background subagents. They resumed from their transcript on the next wake instead of being reported as failed. Both changes were part of agent view, the research-preview feature for Claude Code sessions that keep running without a terminal attached.